The alts-brief skill in Anthropic's Claude for Financial Advisors plugin treats different as-of dates for the same fund as lag, not conflict, because alternatives NAVs (net asset values) are marked on each platform's own schedule and one platform is often a quarter behind another. The fund counts once in every total and flag, at the latest-dated figure. The older figure is shown with its platform and date but feeds no total or flag, including the stale as-of flag. The advisor is not asked to choose. Lag never explains figures orders of magnitude apart; those fall under the Magnitude-Conflict Convention, which names the conflict and excludes the outlier.